The AWS CLI can request zero data retention (ZDR) access for serving end customers, your company's customers, on Amazon Bedrock, provided that you run version 2.42.0 or later. You also need a role in the AWS account that is able to run the setup commands and holds two permissions, `sts:GetWebIdentityToken` and `sts:TagGetWebIdentityToken`. The AWS session must have at least one hour remaining, which means choosing a role that allows sessions longer than an hour.